A game studio uses Claude Platform to write dialogue for side characters. One of its engineers browses the studio's Amazon S3 bucket and finds items older than he expected. He had assumed that nothing would outlast four weeks, so he suspects that deletion is broken.

Older items alone don't prove a fault. The bucket is customer-owned storage for Enterprise Frontier Safeguards (EFS), which is in beta. It receives Sealed Safety Data: prompts, responses, and model reasoning, encrypted in Anthropic's format. The retention period for that data is up to 28 days after the request is sent.

On Claude Platform with Amazon S3, Anthropic deletes an object once all of its contents are past that period. Old versions and some objects stay in the bucket longer, however. The engineer therefore shouldn't read 28 days as a promise that every item in the bucket is gone by then.